Leaving a tool call running on the Claude Messages API creates no extra stored data from the feature itself, as long as the conversation isn't on a message thread. Once it's on a thread, the thread's retention covers the entire conversation, open calls included, and message threads don't qualify for zero data retention (ZDR). Those are the retention terms for async tools, a feature that is itself ZDR eligible, subject to the restrictions that apply to Covered Models.